# Worked Example: Four Boards After a Planning Session

Suppose a product team finishes a planning session and wants its material placed on Zoom whiteboards. A developer on the team has installed the Zoom plugin, a partner-built Claude plugin from Anthropic's knowledge-work-plugins repository, and consults its tools reference for Zoom Whiteboard MCP, an MCP (Model Context Protocol) server. The team has four pieces of material, and each is matched to a tool by its stated purpose.

**Piece one** is a list of problems the team raised, ideas it proposed and next steps it agreed on. Those are the brainstorm inputs that the reference names for `create_a_whiteboard_for_brainstorming`, so the developer selects that tool.

**Piece two** is a recap of the session written as a meeting summary. It goes to `create_a_whiteboard_for_meeting_summary`, which generates a whiteboard from input in that style.

**Piece three** is an analysis of the team's strategy. For this the developer picks `create_a_whiteboard_for_strategy_analysis`, the tool that generates a whiteboard for strategy-analysis content.

**Piece four** is structured input that the developer has already prepared. The tool `create_a_whiteboard_by_script` creates a whiteboard using scripted content or structured input, which makes it the match. Had the team simply wanted a new board, `create_a_whiteboard` would have been the tool to consider, because its purpose is just to create a whiteboard.

Before calling any of them, the developer has one more task. The Zoom plugin's guide lists each of these tools as available on the Whiteboard MCP surface and says to validate the request schema before use, so the developer checks the inputs each tool accepts first.